Marcus administers Claude for a team of grant writers. He has been saving his configuration edits for Friday evenings, worried that a required app restart would interrupt someone halfway through a long drafting session. He would prefer to make changes during the day and decide how much time people get to finish up.

Claude for Government has a setting for this, added in release 2026.08.28.1. "Restart deadline for configuration changes" is under Config > Compliance and telemetry. It sets how long members can keep working after a settings change before Claude Desktop requires the restart that applies the change.

Marcus can open that section of the Config page and set a deadline that suits the writers' working sessions. The setting takes effect on Claude Desktop 1.40609.0 or later, so he should make sure the team's apps are on at least that version before relying on it.